**Starting a brand-new skill. Just make the folder by hand?**

No. The skill-creator skill in Anthropic's financial-services repository tells Claude, in Step 3 of its process (initializing the skill), to always run the `init_skill.py` script when creating a new skill from scratch. The usage is:

```bash
scripts/init_skill.py <skill-name> --path <output-directory>
```

According to skill-creator, the script generates a template skill directory that automatically includes everything a skill requires, which makes creation more efficient and reliable. The step is skipped only if the skill being developed already exists and needs iteration or packaging; in that case the process continues to the next step, editing the skill.